**Network egress for unified Claude**

Network egress, meaning outbound network access, is one of the security controls for the unified Claude experience, which merges Chat and Cowork. For Claude Enterprise it is off by default. Admins choose among four options: off, package managers only, a custom list of domains, or all domains. Egress is also among the settings to check before piloting the unified experience.